**Q: We use a few fairly niche libraries. I assume the Claude Code automation recommender can only suggest whatever is on its built-in lists, so it won't be much use to us?**

That assumption is mistaken. The claude-automation-recommender skill in Anthropic's claude-code-setup plugin does ship with reference files of common patterns, such as `references/mcp-servers.md` and `references/skills-reference.md`. Its output guidelines, however, tell Claude to "Go beyond the reference lists" and use web search to find recommendations specific to the codebase's tools, frameworks and libraries. The guidelines also tell Claude to end its report by noting that the user can request more recommendations for any specific category, so a team can follow up on one area, such as MCP servers, if the first report is too short there.